**Design note: restarts, resumes and model switches with preserved thinking**

*Context.* An agent built on the Claude API resumes stored conversations and routes turns between Claude Sonnet 5.5 and Claude Opus 5.5. Both models run the prefix check: a replayed `thinking` block verifies only if the conversation before it, including `system` and `tools`, has not changed.

*Risk.* A startup path that derives the prompt and tool list afresh changes both while leaving `messages` alone. The API diagnoses this as `system_and_tools_changed`, kind `multiple`. A connector that lands on the second request has the same effect. If resuming also regenerates the environment, instructions or session date in the opening user message, the break is `first_message_rewritten`, with kind `blocks_modified` or `blocks_removed`.

*Decision.* The session record holds the prompt text and tool text as sent, and every later request replays them. The opening message is written once and frozen. Context changes are appended as messages that describe the difference, and no text is moved out of the opening message while a conversation is running.

*Boundaries.* Fresh rendering happens at three points only:

- a new conversation
- a reset invoked by the user
- a request after compaction that sends no thinking blocks

*Model switches.* Changing the `model` field never fails the prefix check by itself, yet a switch gives no licence to re-render. A changed prompt that persists into later requests on the model that minted the blocks is a break. A fixed prompt per model can be one too, when one checking model reads another's blocks. On 2026-12-16, on the Claude API with `prefix_mismatch_behavior` in `"error"` mode, moving from Claude Sonnet 5.5 to Claude Opus 5.5 with per-model prompts or tool sets returned a 400. Both models therefore receive identical `system` and `tools`.